**Q: We've run the gap inventory and the joint audit. Am I right that implementers still can't start translating until I've approved the results?**

That's right. The gap inventory prompt in Anthropic's Claude Code Migration Kit has Claude stop after the joint audit and show the human three things: the counts, the UNKNOWN rows (entries still contested after one revision) and the list of conflicts between the inventory and the rulebook. It states, "No implementer starts until I sign off." The report ends with an estimated duration for the next step, the stress test, given in both wall-clock minutes and active-attention minutes and derived from the row counts just produced.